**Q: During `/security-review` in Claude Code I noticed the text `[not run: blocked by hook`. Another time I saw a line starting with `Ran anyway in`. Where do those come from?**

They belong to one family of three messages: `Not run in /<name>`, `Ran anyway in /<name>` and `[not run: blocked by hook`. In the first two, `<name>` stands for the name that follows the slash.

All three come from `/security-review` or from a Claude Code skill that injects dynamic context, so they aren't unique to the security review. They relate to PreSkillShellCommand decision control, which is the term to look up when investigating them. `Shell command permission check failed for pattern "..."` is a separate message, classed as a command-line error.